**Q: I manage a team but I'm not an admin. Does the Navan plugin for Claude list any tools that aren't labeled for admins?**

It does. The Navan listing in the Claude marketplace has three tools under the `expense___manager_` prefix:

- `expense___manager_searchTransactions`
- `expense___manager_getTransactionDetails`
- `expense___manager_updateTransaction`

All three concern transactions, and each has a counterpart with the same operation name under `expense___admin_`, such as `expense___admin_searchTransactions`.

The listing also has one tool under the `expense___user_` prefix, `expense___user_attachReceiptToTransaction`, whose name refers to attaching a receipt to a transaction. Together these four are the listed expense tools that fall outside the admin group. The remaining non-admin tools are the two HR attribute tools, `company___user_getHrAttributes` and `company___user_getHrAttributeValues`.